Dmitri, a freelance web developer, has just started on a task for a client, and the client's project lead likes the tracker to show who is working on what. He would rather not stop coding to change a label. Because the client uses Linear, the Linear plugin for Claude Code can change an issue's status from a plain-language request. The plugin's marketplace listing gives this example prompt:

```
update the status of issue ABC-123 to In Progress
```

Here ABC-123 is a sample issue ID, and In Progress is the status to set. Dmitri puts the ID of his own Linear issue in place of ABC-123 and sends the request to Claude from his terminal.